A Claude Tag domain entry that matches every port or every method shows this in the Activity Feed with an empty field. When the entry is narrower, its particular ports are listed in `ports` and its methods in `methods`, on both `ccr_agent_proxy_rule_created` and `ccr_agent_proxy_rule_updated`. Emptiness has a second possible cause: these events omit details, including `methods`, where a customer-managed encryption key is in use or the organization couldn't be checked for one. Only Claude Enterprise organizations have the beta Claude Tag API.